**Maximum availability for Claude on Agent Platform**

When availability is the priority and data residency is flexible, requests to Claude Models on Google Cloud (Google managed) can be routed to whichever region has capacity. That routing is what the global endpoint provides, and it is the recommended one of the three endpoint types. A cURL request reaches it at the host `aiplatform.googleapis.com`. In the Python SDK, set the region to `"global"`:

```python
from anthropic import AnthropicVertex

client = AnthropicVertex(project_id="MY_PROJECT_ID", region="global")
```